Where does Claude go on a page that already lists several ways to log in? It goes right beside them. Suppose an application shows its existing sign-in choices together in one area of the page; the option for signing in with Claude is added to that same area. The element that is placed there is the Claude sign-in button from Claude Platform OAuth, which is prerelease software in beta, so its endpoints, parameters, and behavior can still change.